Following up with leads or customers by SMS or email, whether one message or many, runs in a set order in the Lead Follow-Up for GoHighLevel plugin from MakeBox: the message is written, shown for approval, sent from GoHighLevel, and then its delivery is checked. The skill that carries out these steps is `write-follow-ups`.